Learners who want to tell Anthropic which kind of AI instruction suits them best have a way to do so within the materials they study. Anthropic said on August 20, 2026 that it welcomes this feedback. A person finishing a tutorial, for instance, can report what worked and suggest how the company could do better, and the same opportunity comes with each course and each use case. These three formats are all part of Claude Academy, available at academy.claude.com.